# Worked example: reconciling the counts in the Claude Cookbooks latency runs

Two of the data files behind the Claude Cookbooks latency optimization notebook, `sweep.jsonl` and `race.jsonl`, start from one number and arrive at a smaller one, each for its own reason.

**Step 1: attempts in sweep.jsonl.** This file of roughly 8.4 MB covers 3 rounds and 33 settings, all with prompt caching on. The run made 15,246 task attempts. Two rules removed some of them:

- 67 attempts had a cold cache on the first request.
- 7 attempts had a request that was tried again.

Together that is 67 + 7 = 74 attempts, and 15,246 − 74 = 15,172, the number that counts.

**Step 2: attempts in race.jsonl.** Nothing is subtracted here. The final run made 16,632 attempts over 3 rounds and 36 settings, and all 16,632 count. Caching was on for every line, and each setting's cache was written ahead of its tasks, so no counted attempt found the cache cold.

**Step 3: settings in the final ranking.** The reduction in race.jsonl applies to settings. The notebook sets a 95% bar, and Haiku 5.5 at `low` effort fell short of it on the baseline loop. The notebook leaves that model setting out and ranks the other 32. The gap of 36 − 32 = 4 matches one model setting run with prefetch on or off and bigger pages on or off.